# Worked Example: From Installed Packages to a Working API Key

A developer on Windows is starting a TypeScript chatbot that connects to Model Context Protocol (MCP) servers, using the TypeScript MCP SDK 2.0.0 or higher. In a new directory she runs these PowerShell commands:

```powershell
npm init -y
npm install @anthropic-ai/sdk @modelcontextprotocol/client dotenv
npm install -D @types/node typescript
new-item index.ts
```

On macOS or Linux the last line would be `touch index.ts`. The `-D` line installs dev dependencies, while the three runtime packages reappear as imports in `index.ts`:

```typescript
import Anthropic from "@anthropic-ai/sdk";

import { Client, ProtocolError } from "@modelcontextprotocol/client";
import type { CallToolResult } from "@modelcontextprotocol/client";
import { StdioClientTransport } from "@modelcontextprotocol/client/stdio";
import readline from "readline/promises";

import dotenv from "dotenv";

dotenv.config({ quiet: true });
```

`StdioClientTransport` is the one MCP import that uses the `/stdio` subpath. `CallToolResult` is a type, so it takes `import type`.

The API key then travels through three stages. First, she obtains an Anthropic API key from the Claude Console and saves it in `.env` in the form `ANTHROPIC_API_KEY=your-api-key-goes-here`. The key must stay secure, so `.env` is added to `.gitignore`:

```bash
echo ".env" >> .gitignore
```

Second, `dotenv.config({ quiet: true })` loads the variables in `.env` into the environment. Third, a getter in her `MCPClient` class reads the key when the Anthropic client is first needed:

```typescript
private _anthropic: Anthropic | null = null;

private get anthropic(): Anthropic {
  return (this._anthropic ??= new Anthropic({
    apiKey: process.env.ANTHROPIC_API_KEY,
  }));
}
```

Constructing `MCPClient` therefore creates no Anthropic client; that happens on the first access to `this.anthropic`.